A home weather-station dashboard on `claude-opus-5-6` hits two refusals to open links. One address was composed by Claude itself. The other came from the dashboard's own lookup function and has an API key in its query string.

Both follow from rules of the web fetch tool on the Claude API that reduce data exfiltration. A URL that appears only in Claude's output cannot be fetched. It must have appeared earlier in a user message, a client-side tool result, or a previous web search or web fetch result. Separately, a URL that appears to contain a credential, such as an API key or password, is blocked unless that credential appears in the system prompt or in the text of a user message. A tool result alone does not satisfy that second rule.

Residual exfiltration risk remains even with both rules in force.